**Our per-project figures for an earlier month shifted between two pulls from the Usage and Cost Analytics API. How do I work out why?**

Compare your organization's total across the two pulls. If the total changed along with the rows, the usage and cost themselves were updated, which the data freshness rules of the Usage and Cost Analytics API (beta, header `analytics-usage-cost-2026-08-24`) allow after the fact.

The other cause to consider is movement between projects. Some usage from before December 15, 2026 (UTC) can change projects. A move like that alters the per-project rows but leaves the organization's total where it was, so an unchanged total for such a period fits this explanation.